A new member of a multinational's legal team asks her supervisor how one AI proposal could be fine in one place and a problem in another. She wants concrete cases.

The use-case-triage skill in Anthropic's claude-for-legal ai-governance-legal plugin gives three sample conflicts for Claude to flag after checking every regime in the practice profile's `## Regulatory footprint`:

- "APPROVED under US law, but triggers EU AI Act Article 27 FRIA if EU residents are affected — confirm whether any affected individuals are in the EU."
- "Standard tier under your governance framework, but NYC LL144 requires a bias audit if used for hiring decisions affecting NYC residents."
- "Low risk under Australian AI Ethics Framework, but may be high-risk under the Colorado AI Act if Colorado residents are affected."

Each sample turns on where the affected people are. The skill gives such cases the strictest applicable treatment.